**The purpose of inline comment classification**

Inline comment classification is the step in Claude Code Action that sorts unconfirmed comments once a session ends. A comment counts as unconfirmed when `mcp__github_inline_comment__create_inline_comment` was called without `confirmed: true`, and such comments are buffered rather than posted at once. According to the action's solutions guide, the buffering and classification prevent test comments made by subagents, the secondary agents working within a session, from reaching pull requests. Real review comments still post.